`high` effort, and the levels above it, cause Claude Fable 5.2 to think before almost every reply, including a reply to a greeting. If basic requests take a while or cost more than expected, use a lower effort level for those turns. Prompting is not a substitute: in Anthropic's testing, an instruction to answer directly without deliberating didn't stop the model from thinking at `medium` and above.